An IT administrator at a logistics firm, Marguerite, runs an internal assistant connected to several servers. One morning a buggy inventory server fired hundreds of prompts through the assistant's model in a few minutes, and nothing slowed it down. She asks the developers what safeguard was missing.

Those prompts came through Sampling, the Model Context Protocol (MCP) feature that lets servers request LLM completions via the client without holding API keys of their own. Because the client controls model access, the 2026-07-28 specification lists rate limiting among its security considerations: clients that support Sampling SHOULD implement it. The limit therefore belongs in the assistant, which acts as the MCP client.

Marguerite's team should also plan ahead. Sampling is deprecated as of protocol version `2026-07-28`, so new implementations SHOULD NOT adopt it and existing ones SHOULD migrate to integrating directly with LLM provider APIs.